`project_ids[]` on the Claude Compliance API's remote session list (`GET /v1/compliance/apps/sessions/remote`, covering sessions that run in the cloud) accepts only the IDs of projects in the new projects experience. Passing a classic project's ID returns a 400 `invalid_request_error`:

```text
project_ids[] does not take this kind of project yet. Each session names its project in claude_project_id.
```

The fix is to list without the filter and match on the `claude_project_id` of each session. The unfiltered list leaves out some sessions.